An unpaid invoice over 30 days past its due date, an open HubSpot deal idle for 7+ days (stalled), an open HubSpot deal whose `closedate` has already passed (slipped), and a Gmail or Microsoft 365 thread matching `is:important` or escalation keywords are all treated as risks by Anthropic's business-pulse skill. Claude is told to check for them at the same time as it pulls metrics, not afterwards. The Small Business plugin's skill calls this set of checks the risks scan.